A developer of a travel-booking chat built on Claude hears from testers that "it sits there before anything happens." His dashboard records only how long each complete reply took, which mixes the opening pause with the time spent producing the rest of the text.

The metric that isolates this pause is time to first token (TTFT). Tokens are the small units of text that a language model works with, and TTFT measures how long the model takes, after receiving a prompt, to generate the first token of its output. A lower figure means that the model begins its response sooner. TTFT covers only that first token, not the completion of the answer. Tracking it as a separate number lets him see whether the wait his testers describe is shrinking as he makes changes.